**Q: How do I see which listeners are loaded in the email-agent demo, or grab one by its ID?**

`ListenersManager`, the TypeScript class that loads listener scripts in the email-agent demo of Anthropic's claude-agent-sdk-demos repository, has a method for each:

```typescript
getAllListeners(): ListenerConfig[] {
  return Array.from(this.listeners.values()).map(l => l.config);
}

getListener(id: string): ListenerModule | undefined {
  return this.listeners.get(id);
}
```

`getAllListeners()` returns the `ListenerConfig` of every loaded listener, which holds fields such as `id`, `name` and `event`. `getListener(id)` returns the `ListenerModule`, meaning both the config and the handler function, or `undefined` if no listener with that ID is loaded. Listeners whose `config.enabled` is false are skipped at load time, so neither method returns them.